Claude for Excel, the Excel add-in for Pro, Max, Team, and Enterprise plans, has two best practices that apply before editing begins. Start with a trusted copy of the workbook before asking Claude to edit widely, and be specific about what should be changed. A specific request looks like "Change the discount rate to 8% and update dependent calculations."